Pre-built and custom are the two categories of Agent Skills, the modular packages that extend what Claude can do, and product support for them is uneven. The Claude API accepts both categories, and so does claude.ai. Claude Code accepts custom Skills only as far as document work goes: Anthropic's pre-built Skills for PowerPoint, Excel, Word and PDF are not available there, although Skills that you write yourself are supported.